A freelance web developer named Tomás has agreed to add a chat helper to a client's site using Claude on Amazon Bedrock. He has never sent a request to Claude from code, and he also needs to learn how to keep a conversation going over several messages.

His starting point is the "Working with the API" part of the Claude Academy course "Claude with Amazon Bedrock". Its lessons run in this order: accessing the API, making a request, multi-turn conversations, system prompts, temperature, streaming, controlling model output and structured data. The second and third lessons address his two immediate questions.

After the structured data lesson, the part closes with a quiz on working with the API. It takes 3 minutes and is the first of the course's 8 quizzes.